The `stop_reason` field of a Claude API response takes the value `"max_tokens"` when the output reached the request's `max_tokens` cap:

```json
{ "stop_reason": "max_tokens" }
```

Because the model never sees the cap, it does not plan its answer around it, and the text is cut off mid-thought. Application code should record such a response as a failed attempt. Sending the request again with the same cap is the retry to avoid.